**We see "status 400," not the "different conversation" text. Same problem?**

*Rolled self-hosted Claude Managed Agents back to 0.16.x. We don't use the Claude API as our model provider. Existing sessions fail each turn with `the model request failed with status 400`.*

Yes, if it arrives as `model_request_failed_error` on every turn. After a rollback to 0.16.x or earlier, that error is worded by provider:

* **Claude API:** `The block is bound to a different conversation`
* **Other providers:** `the model request failed with status 400`

These releases can't always continue a session that a newer release served. Start a new session for now. A session failing this way can continue after your next upgrade, unlike one that fails with `unknown_error`, which has ended.